IAM actions, the reference for permissions on Claude Platform on AWS, also lists the endpoints you can call to script the Claude side of customer-managed encryption keys (CMEK). That side covers two tasks: adding the AWS KMS key and attaching it to a workspace. Both can be done by hand in the Claude Console after signing in through AWS, but the console is optional. Attachment remains a step that can't be undone.